`client_id`, `scope`, `params`, and `auth` are optional fields of the `exchange` block in the `oauth_exchange` credentials of a self-hosted Claude Managed Agents server. They supply whatever extra input your OAuth token endpoint requires when it trades an assertion (the signed statement from your callback) for a model gateway token. Without them, the server sends the endpoint just `grant_type` and the assertion. Should these four fields still not satisfy the endpoint, drop `exchange` altogether. The callback must then get the access token itself and return it in `assertion`, and the server forwards that value to the gateway.